# Why an OAuth connection was revoked: the Claude API compliance record

An OAuth connection is the consent given to an OAuth app. When that consent is revoked, the app can no longer get new tokens through the connection. The Claude API compliance activity feed, served at `GET /v1/compliance/activities`, reports the event as a `platform_oauth_connection_revoked` activity. The record carries `oauth_client_id`, `oauth_connection_id` (the tagged ID of the revoked connection), an `actor` and an optional `reason`.

Two reasons are recorded, and each one determines what kind of actor appears. `superseded` means that a member approved the same app again and the newer approval ended the older connection. That member is the actor. `refresh_token_reused` means that a refresh token issued through the connection was presented after it had already been replaced or revoked. No person acted in that case, so the actor is a system actor.

Many records have no `reason` at all. The field is absent in four situations: a person revoked the connection directly, the app itself revoked it, a system actor revoked it for a reason outside the listed ones, or the record is an older one. For a direct revocation by a person, `actor` identifies who did it. The schema also lists `unspecified`, but that value is never recorded. More values may be added over time, and a reader should treat an unfamiliar one as simply another reason.

The feed is not a complete ledger of revocations. Some are never recorded, and a revocation by the app, or by the organization that registered the app, is recorded only in that organization, if it is recorded at all.